On her dim laptop screen, a graduate student can barely read the hints and timestamps in Claude Code. The thin divider lines are fading into the background too. She has been turning up the brightness of the whole display to cope.

A Claude Code custom theme lets her brighten just those elements, and they belong to two separate tokens. The `inactive` token colors secondary text such as hints, timestamps, and disabled items. The `subtle` token colors faint borders, dividers, and symbols. Changing `subtle` alone would leave the timestamps as they are, so she sets both in the `overrides` object of a JSON file in `~/.claude/themes/`:

```json
{
  "name": "Readable",
  "base": "dark",
  "overrides": {
    "inactive": "#cbd5e1",
    "subtle": "#94a3b8"
  }
}
```

She selects it in `/theme`. Claude Code watches that folder and reloads changed files, so later tweaks apply to her running session.